**Can Claude delete things in Kit through the Kit MCP, or only create them?**

It can delete some things. The Kit MCP, the Claude marketplace connector for the Kit email marketing service, lists four tools that delete a single item: `delete_broadcast`, `delete_custom_field`, `delete_sequence` and `delete_sequence_email`. These cover a broadcast, a custom field, a whole sequence and one email within a sequence. Tags have a bulk deletion tool, `bulk_delete_tags`, which removes tags in bulk. Taking a tag off subscribers is a different operation, handled by `bulk_remove_tags_from_subscribers`.